**Q: Before rerunning setup for our Claude Enterprise MCP tunnel, I like to wipe old state. Safe to delete the Secret or the data folder?**

Don't delete either one. On Helm and Argo CD, keep the `mcp-tunnel` Secret. On Docker Compose, keep the `data/` directory. These locations can hold a certificate authority (CA) that is already on the tunnel, and setup keeps that CA when it runs again.

If your install uses another install name, that name takes the place of `mcp-tunnel`. When a failed first Helm install has to be removed, `helm uninstall mcp-tunnel -n mcp-tunnel` keeps the Secret, so that step is compatible with this rule.